Canva Design Skills - Automations.app is a plugin listed in the Claude marketplace and made by Automations.app. It provides twelve independent Canva design workflows. According to its listing, these workflows cover briefs, brand kits, social assets, ads, presentations, templates, accessibility and export. Among the included skills are canva-design-brief, canva-brand-kit-review, canva-ad-creative and canva-accessible-layout, each of which handles one kind of Canva design task.